On her first week as finance operations lead, Priya inherits a TRES Finance organization and wants to know which blockchains and exchanges her predecessor turned off. She types into Claude Code: "Show me which platforms are disabled."

For this request, the tres-settings-management skill of the TRES Finance plugin tells Claude to run a single read query against the TRES MCP GraphQL API:

```graphql
query { admin { disabledPlatforms } }
```

The `disabledPlatforms` field is a quick list of platforms whose collection is fully disabled. The skill then tells Claude to present the result as a clean list. If there are many results, Claude groups them by chain family, the top-level grouping in which `ethereum`, for example, covers Ethereum, Arbitrum and Polygon.